"How much of this do we have to operate ourselves?" asks the lead engineer on a brewery's planning assistant, which must read tank schedules from in-house software and search the web for hop harvest news.

On the Claude API the answer differs for the two features. The tank lookup is a user-defined client tool, which gives the team two duties. It executes each call, and it drives the agentic loop: while `stop_reason` is `"tool_use"`, run what the `tool_use` blocks ask for, send `tool_result` blocks back, and continue. The news lookup can use `web_search`, a server-executed tool. Anthropic handles execution there, and the team reads results instead of producing them, never building a `tool_result` for it. The application steps in mainly when a turn pauses with `pause_turn` or also calls a client tool.